**Tool descriptions under Claude Agent SDK tool search**

A tool's description is one of the two things that tool search matches queries against in the Claude Agent SDK, the other being the tool's name. Tool search is the feature that discovers and loads tool definitions on demand. Descriptions that contain specific keywords match more queries than generic ones. "Search Slack messages by keyword, channel, or date range" is the stronger description, and "Query Slack" is the weaker, generic one.